Over 200 languages is the range in which a customer support chatbot built on Claude can converse. That reach spares a support team two kinds of per-language work: maintaining separate chatbots and running extensive translation processes. It comes from Claude's multilingual capabilities, which Anthropic's customer support agent guide lists as a reason to select Claude over other LLMs when you need scalable multilingual support.